**How to put a question to Claude through Rippit**

Rippit is a Claude marketplace plugin for bulk AI analysis of large datasets. These steps run from loading data to working with the results.

**Step 1: Choose how the data arrives.** CSVs and other files can be uploaded. Rippit also has pre-built integrations, with Gong, Salesforce, Zendesk, Intercom and Snowflake among them. Data can be sent through the bulk ingest API as well, and targeted web content can come in through Exa.

**Step 2: State the task.** The three example prompts in Rippit's listing show the kind of request to make:

- "Upload this CSV of lost deals and tag each one by the reason the customer gave."
- "Read every support ticket from last quarter and rank the product issues driving the most volume."
- "Compare competitor pricing pages with what customers say about price"

**Step 3: Let Claude work with the data.** For data and tables, Claude has `list_data_sources`, `upload_csv`, `read_table`, `describe_table`, `describe_column`, `aggregate_table` and `pivot_table`. The plugin also supplies `get_report_guide` and `ping`.

**Step 4: Carry the work into worksheets.** Claude's worksheet tools in Rippit are `create_worksheet`, `list_worksheets`, `create_worksheet_template` and `describe_worksheet_template`; `enrich_worksheet`, `get_enrich_status` and `update_enrichment`; `add_formula_column` and `read_formula_syntax`; and `export_worksheet`.